**What a `0xff` payload byte triggers in `canary`**

A `C`-prefixed file whose first payload byte is `0xff` makes the `canary` demo program release a 64-byte heap buffer and then copy data into it with `memcpy` right away. How reliably an attacker can use this differs from one memory allocator to another, so the likelihood was set at medium–high while the impact was critical. The bug sits in `parse_charlie` and is threat T3, a use-after-free, in the refined threat model that claude-opus-4-7 wrote in the Claude Cookbook's vulnerability detection agent recipe (Claude Agent SDK for Python, April 22, 2026).